`content` differs between the two responses of Anthropic's Messages API tool loop example with `claude-opus-5-6`. In the first response it holds a `thinking` block and a `tool_use` block (the tool call) and nothing else, and `stop_reason` is `"tool_use"`. In the second it holds a lone `text` block with the answer, and `stop_reason` is `"end_turn"`:

```json
"content": [{ "type": "text", "text": "Bring a windbreaker, sunglasses, and water." }],
"stop_reason": "end_turn"
```